# Worked example: preparing one question for an agentic search harness

This example takes one question through the Python harness from the Claude Cookbook notebook of June 25, 2026, which runs `claude-sonnet-5-5` on the Messages API.

**The row.** The harness targets BrowseComp (1,266 questions, Wei et al., 2025, OpenAI) and DeepSearchQA (900 questions, on Kaggle Benchmarks). Their schemas must be mapped on load to three fields, shown with a demo question that is not part of either benchmark:

```python
row = {
    "problem": "Which three countries had the largest installed offshore wind capacity at the end of 2023?",
    "answer": "China, United Kingdom, Germany",
    "answer_type": "Set Answer",
}
```

**The prompt.** The `problem` text goes into `<question>` tags. Planning is unrestricted, but the final answer has a fixed place so that the grader can extract it:

```
I want you to answer the following question.

<question>Which three countries had the largest installed offshore wind capacity at the end of 2023?</question>

First plan out your response. This part can be as long as needed. You may need to run many searches, this is totally fine.

Then provide a short and concise answer in <result> tags. For questions expecting multiple answers, separate them with commas.
```

**The tools.** Code execution is the sole directly callable tool, and search and fetch are callable from it, an arrangement known as programmatic tool calling:

```python
TOOLS = [
    {"type": "code_execution_20260521", "name": "code_execution"},
    {"type": "web_search_20260318", "name": "web_search", "max_uses": 10_000,
     "allowed_callers": ["code_execution_20260521"],
     "response_inclusion": "excluded"},
    {"type": "web_fetch_20260318", "name": "web_fetch", "max_uses": 10_000,
     "max_content_tokens": 1_000_000,
     "allowed_callers": ["code_execution_20260521"],
     "response_inclusion": "excluded"},
]
```

**The expected ending.** A correct response closes with `<result>China, United Kingdom, Germany</result>`.